Customers of a no-code chatbot builder pick their Claude model from a dropdown. One option, "let the bot script its tool lookups," only works on some models, and the maintainer has been keeping a hand-edited list to decide when to gray it out.

That option corresponds to programmatic tool calling, where Claude calls custom tools from code in a code execution container. Support can be checked ahead of any request through the Models API: read the chosen model's `capabilities.code_execution.supported` value and enable the option based on it.

Checking this field is sounder than testing whether a model accepts the tool version. The feature needs the code execution tool at `code_execution_20260120` or later, but Claude Haiku 4.5 accepts those versions without supporting programmatic tool calling.